To get Claude to summarize a conversation at a chosen moment, an application makes an extra call outside the normal back-and-forth of turns. That call sends the current history, as it stands, in `messages`. What marks it as a summary request on the Claude API is the field `"compaction": {"type": "summarize"}`, which belongs to the beta on-demand compaction feature and is sent together with the beta header `compact-2026-09-04`.